**Neither "Add user profile" nor the exclusive-workspace checkbox appears. Stuck?**

*I want one workspace reserved for a single customer under Enterprise Frontier Safeguards (EFS). We have zero user profiles, and the Claude Console gives me no button to add one.*

The API gets you past both gaps. When the Console doesn't show **Add user profile**, create the customer's user profile with the API. That step comes first because the **Use this workspace exclusively for one of your customers** checkbox needs at least one user profile, and you have none yet. After the profile exists, look for the checkbox again. If it's still missing at that point, ask your Anthropic account team.